Marcus is CTO of a ticketing startup whose Claude-built prototype is about to serve real customers. His board asks who picks up the phone if something breaks and whether uptime is promised in writing. According to its Claude Marketplace listing, Netlify Enterprise offers enterprise support and SLAs (service-level agreements) for this stage. The listing names three parts: dedicated support, uptime guarantees and expert onboarding. It says these are for teams moving from prototype to production at scale, which matches the transition Marcus is making. For his board's two questions, the listing's answers are dedicated support for problems and uptime guarantees for availability, with expert onboarding to help his team get started on Netlify Enterprise.